Code execution lets Claude query a data file rather than read it as prompt text. On Claude Platform, when a task requires computing over a table, upload the file with the Files API and give the model code execution to run its queries against it. Pasting the table into the prompt is the approach to avoid, because the pasted data is input on every request that includes it.